# Decision guide: will another permission mode let `Remove-Item` run?

Suppose Claude Code blocks or questions a `Remove-Item` command from the PowerShell tool, and you wonder whether switching permission modes would help. The answer depends on the target. Ask the following questions in order and stop at the first yes, because Claude Code applies the first case that matches.

**Is the target a system path?** That means your home directory, the filesystem root, a drive root, or a top-level directory of either root. No mode helps. Claude Code denies the command without asking, even under `bypassPermissions`.

**Is it a wildcard?** A lone `*` or a path ending in `/*` or `\*`, `$dir/*` included, is also denied in every mode with no prompt.

**Is it the working directory or a parent of it, with `-Recurse`?** Here the mode decides:

| Permission mode | Result |
| :- | :- |
| A mode that asks, such as Manual (`default`) | You are prompted |
| `auto` | The command goes to the classifier, the model that reviews actions in your place |
| `dontAsk` | The command is denied |
| `bypassPermissions` | This check is skipped |

The order matters when one target fits two cases. Take a session working in a project somewhere under `C:\Users`, and this command:

```powershell
Remove-Item -Recurse C:\Users
```

`C:\Users` is a parent of the working directory, but it is also a top-level directory of a drive root. The system-path case comes first, so the command is denied outright, and `bypassPermissions` mode does not change that.